Turning a Canva Enterprise brand template into a finished design is an asynchronous job. The request carries `brand_template_id`, a `title` and a `data` object whose fields take the form `{ "type": "text", "text": ... }` or `{ "type": "image", "asset_id": ... }`. The first reply looks like this:

```
{ "job": { "id": "<job_id>", "status": "queued" } }
```

The design ID needed for export, `result.design.id`, appears once `GET /autofills/{job_id}` reports `status == "success"`. This operation is autofill, started with `POST /autofills`, as described by the canva-creator skill in Anthropic's small-business plugin.